**Finding out why a login was refused**

An ECS task that drafts lesson plans for teachers keeps getting a `401` when it presents its AWS-signed token to Anthropic. The developer has added verbose logging, but the response says only `Authentication failed`.

More logging won't reveal the cause. When a Workload Identity Federation (WIF) exchange at `https://api.anthropic.com/v1/oauth/token` fails, the `401` `authentication_error` response can be opaque. The deny reason appears in the Claude Console, on the authentication history page at `platform.claude.com/keys/workload-identity?tab=history`.

Read the reason there, then compare it with the usual suspects. For tokens from AWS STS `GetWebIdentityToken`, which an ECS task uses, the most common AWS-side cause is an `iss` mismatch: the account's STS issuer URL must equal the registered `issuer_url` exactly. For EKS projected tokens, the most common cause is an `aud` claim that doesn't match the federation rule.